Year-end results are out, and an investor relations coordinator has a presentation full of last quarter's figures. The slides and story can stay, but the earnings numbers and the peer valuation table are now stale.

For this, the Pitch Agent plugin for Claude includes `deck-refresh`, a component that updates a presentation with new numbers. The plugin's marketplace listing gives four examples of such updates: quarterly refreshes, earnings updates, comp rolls (bringing the comparable company figures forward) and rebased market data. It also quotes the kinds of request the component is meant for, including "update the deck with Q4 numbers" and "refresh the comps". The coordinator's two problems line up with those two phrases: the first covers the outdated earnings figures, and the second covers the peer table.